**Q: `pull_request_target` usually makes me nervous about running untrusted code. My understanding is that Agent Approval Check never pulls the PR's code at all. Correct?**

Correct. Agent Approval Check, the action in anthropics/claude-code-action that requires human approvals on agent-authored pull requests, never checks out the PR's branch. It reads PR metadata through the GitHub API instead. For that reason, its README says the usual `pull_request_target` code-execution risk does not apply.

One related warning concerns your own workflow. If you set the `config_file` input to read an agent-identities YAML file, check out the base branch and never the PR head ref, which would let the PR author control the config and bypass the check.